At an architecture firm, the administrator switched off user-added plugins in Claude Desktop on 3P. She now wonders whether a designer who picks Claude.ai on the sign-in screen is still held to that rule.

The restriction comes from the managed-configuration key `userPluginUploadsEnabled` ("Allow user-added plugins"), which hides the options for adding a plugin and refuses uploads when it is off. It applies only while the app runs in third-party mode. A user who chooses Claude.ai at sign-in can leave that mode, and outside it the key does not apply.

Closing the gap takes a second key. `deploymentMode` is the setting for preventing users from leaving third-party mode in this way, so she should configure it alongside `userPluginUploadsEnabled`.